**Design note: why the 4D exercise ends with reflection on process**

The end-to-end 4D workflow exercise in AI Fluency for K-12 Educators, a course on Claude Academy, has an educator complete a real task with AI while keeping a log. The exercise continues after the output exists. Its closing activities match a takeaway from the lesson "Tying it all together": the skill that an educator builds is owning the process, not the output.

Part III, the debrief, is written in the educator's own notes with the completed output in hand. It has two prompts. The first reviews the course's four competencies, known as the four Ds: Delegation, Description, Discernment, and Diligence. The educator considers how each one played out and marks the points where they looped back or changed direction.

The second prompt turns to the log from Part II, the stage where the educator answered questions about their prompts, the quality of the AI's output, their edits, their own additions, and their ownership of the result. The educator finds the question that drew the longest answer and the question that felt hardest, and then considers what those reveal about where their instincts are strongest and where growth is still possible.

A conversation with a colleague follows. The educator brings the log, and the two debrief together. The stated purpose is to share processes, and comparing outputs is explicitly not the aim. The log suits that purpose because it records the educator's requests, judgments, changes, and reasons.